**Test plan: client behavior around a `fallback` block**

Scope: a travel-planning client that calls `claude-sonnet-5-6` on the Claude API with Resumable Messages enabled. The feature is in beta under the `resumption-2026-10-08` header. When Claude refuses mid-turn and another model takes over, a `fallback` block separates the two models' output inside one `assistant` message.

Fixture, as an ordered list of complete blocks in that message:

1. Text A, an itinerary draft by the refusing model, with no tool result anywhere after it
2. Tool call B, which never received a result
3. The `fallback` block
4. Text C, the itinerary started again by the model that took over

**Test 1: no doubled itinerary.** Render the turn and assert that the screen shows C and not A. Because no tool result follows A, that text gets started over past the `fallback` block, so a renderer that prints every text block shows the traveler two itineraries.

**Test 2: hiding is not deleting.** Build the next request and assert that A is still in `messages`. The first copy leaves the display only.

**Test 3: the tool runner stays idle.** Mock the booking tool and assert zero invocations for B. The API skips a result-less call located before a `fallback` block in the same `assistant` message, and running it is forbidden.

**Test 4: no history cleanup.** Compare blocks 1 to 4 in the outgoing request with the stored response and assert equality. A sanitizer that removes B for lacking a result, or A for being superseded, fails this test. Skipping B is the API's job.

**Test 5: incomplete blocks.** Stream a server-side fallback in which a block closes with `incomplete: true`. Assert that the client leaves that block out, removes it from the screen, and places the `fallback` block at its `index`.